Members of a gym chain talk to a workout coach bot for weeks at a time. Quick check-ins go to Claude Haiku 5.5 and training plans go to Claude Sonnet 4.6, both through Microsoft Foundry (hosted on Anthropic). The developer wants each week's chat folded into a recap every Sunday night, whichever model is in use.

Both models qualify for on-demand compaction, a Messages API beta that returns a signed summary block in place of a reply. On Microsoft Foundry (hosted on Anthropic), and equally on Claude Models on Google Cloud (Anthropic managed or Google managed), the Sonnet and Haiku coverage is Claude Sonnet 5.6, Claude Sonnet 5.5, Claude Sonnet 5, Claude Sonnet 4.6 and Claude Haiku 5.5.

The Sunday job sends the history with `"compaction": {"type": "summarize"}`, the usual system prompt and tools, and the `compact-2026-09-04` beta header. Monday's request opens with the block and carries the header again.